Skipping real examples looks like a shortcut when building an eval for a Claude-powered app, but it increases the developer's work. The generated cases turn out simplistic, and the effort spent steering them afterwards exceeds what writing cases by hand would have taken. Anchoring generation on a few real examples addresses the problem, which is why `/claude-api build-eval` says not to synthesize inputs cold, meaning from the prompt alone with nothing real as a basis.